**A freelancer skips the calendar prompt**

Luis teaches guitar privately and has a Claude Pro plan. Each week Claude adds about twenty lessons to his Outlook calendar, and he taps a confirmation for every one.

He can change this himself. On Free, Pro, Max, and Ultra plans, outside "Automatically approve" mode, Claude asks by default before using the Microsoft 365 connector's tools for sending or forwarding email, sending Teams messages, creating, changing, deleting, or responding to calendar events, and setting an automatic reply. Each user can choose Always allow for any of these tools, and Claude then uses that tool without asking.

Luis picks Always allow for `outlook_create_event` and leaves `outlook_send_mail` on the default, so outgoing email still needs his confirmation. If he connects a personal Microsoft account, the Teams tools and `outlook_set_vacation` aren't available.